**Q: Zoom Video SDK on Windows: what can it do?**

According to the video-sdk/windows skill in the partner-built Zoom plugin (Anthropic's knowledge-work-plugins repository), the Zoom Video SDK for Windows offers four functional features:

- **Full video session control.**
- **Raw audio/video capture**, with PCM and YUV I420 named as the formats.
- **Raw media injection**, which the skill glosses as virtual audio/video.
- **Cloud recording and live streaming.**

Capture and injection appear as separate items, so raw media is covered in both directions: an application can capture raw audio and video, and it can also supply its own as virtual audio or video. The same feature list adds one platform item, support for x64, x86 and ARM64.